Tomás maintains an export job and wants each Artifact version made of several files to arrive as one bundle. He also needs to know whether every kind of Artifact will be bundled.

In Anthropic's Compliance API, the Download Code Artifact Version Content endpoint streams one version of an Artifact:

```
GET /v1/compliance/apps/code/artifacts/{artifact_id}/versions/{version_id}
```

When Tomás calls it with `multi_file_format=zip`, a version with more than one file comes back as a ZIP archive of its files. There is an exception for a version of a Claude Doc or a Claude Sheet, meaning an Artifact whose `artifact_type` is `claude_docs` or `claude_sheets`. The ZIP behavior does not apply to those versions. His job should therefore expect an archive when three things hold: the option is set, the version has more than one file, and the Artifact is neither of those two types.